The earnings-night workflow in Anthropic's guide "The AI investment firm" is run by a scheduled agent. Through connectors, the agent reads the release, the transcript and the filings. It compares the results with consensus and with the team's model, updates that model and drafts a first-take note. The analyst starts the day with a marked-up model and a note to review and edit before the market opens.